A legal secretary has two counting problems on her desk. A letter arrived electronically and she needs the last day for responding. A debtor paid late, and the attorney wants to know how much has accrued and whether an older claim can still be pursued.

The Lawtern plugin for Claude assigns such work to the `terminy` skill, which performs legal calculations with Lawtern calculators. It works out the end of civil and procedural deadlines, also where e-Doręczenia, PUE ZUS or the information portal (portal informacyjny) is involved. It also calculates limitation periods (przedawnienie), statutory interest and interest for delay, which covers the attorney's two questions. The plugin deals with Polish and EU law, and its marketplace listing states that answers are informational and do not constitute legal advice.